While debugging a workspace-management tool for a ticketing marketplace, a developer compares two requests. His hand-written call puts the Admin API key in `x-api-key`, but the upgraded Anthropic SDK sends the same key in a different header. He worries that one of them is wrong.

Both are valid. The Admin API, which manages an Anthropic organization under `/v1/organizations/*`, accepts an API key in either header:

```
x-api-key: sk-ant-admin...
```

```
authorization: Bearer sk-ant-admin...
```

The difference he saw comes from the release he installed. SDK and `ant` CLI releases that send API version `2026-10-21` send the API key as `authorization: Bearer`. His raw HTTP call can keep `x-api-key`. A bearer header in a captured request also doesn't prove that an OAuth token is in use, since those releases carry an API key the same way.